**Q: What kind of output is `read_page` supposed to give Claude? I assumed any dump of the page's text would do.**

A plain dump leaves out the part that makes elements clickable by name. In the Claude API's browser use tool (`browser_toolset_20260801`), the `read_page` member is answered with text in which elements carry bracketed references. A Python stub shows the format:

```python
def read_page():
    return 'link "Docs" [ref_1]\nbutton "Search" [ref_2]'
```

Claude can later pass one of those references as a click target. To press the Search button, a `left_click` call arrives with this `input`:

```json
{ "target": { "type": "ref", "ref": "ref_2" } }
```

Your click handler then acts on the element labeled `ref_2`, and no screenshot is needed to locate it first.